An admin who wants particular people or groups to receive the Claude in Chrome browser extension can push it out with existing Chrome management tooling, such as the Google Workspace admin console or an MDM (mobile device management) system. That approach is called managed deployment. If users are instead left to fetch the extension from the Chrome Web Store on their own, the approach is called self-service. Either one depends on the extension being enabled for the Team or Enterprise organization first.